A Claude Enterprise organization without group mappings (role assignment based on identity provider groups) moves people to custom roles from its member list. On Organization settings > Members, the admin picks members with the help of the Role and Group filters and clicks "Update # selected." The Action is set to "Change role," the Role is set to "Custom," and "Update members" applies the change. This sequence is known as the bulk assignment tool.